A discovery development can make the CISO relevant to a litigation matter, and new facts can push a matter toward reserve or disclosure. To bring such shifts to counsel's attention, a briefing in Anthropic's claude-for-legal repository asks whether a new stakeholder is needed, whether the `materiality:` category still applies and whether the `risk:` rating still fits the case. The questions are framed as a prompt rather than an answer. They make up the risk re-assessment check in the litigation-legal plugin's `matter-briefing` skill.